**Q: Is Claude Opus 5 only on Anthropic's own API? We buy most things through cloud providers, and I'm also curious about Dreams.**

Claude Opus 5 (`claude-opus-5`) is not limited to the Claude API. It is offered in five places:

- the Claude API
- Claude in Amazon Bedrock
- Claude Platform on AWS
- Claude Models on Google Cloud (Google managed)
- Claude in Microsoft Foundry

AWS customers therefore have two routes, while Google Cloud and Microsoft each have one. As for Dreams, which is a research preview, it has supported Claude Opus 5 since August 1, 2026, shortly after the model's July 24 launch.